`workspace_id` on an API key is ambiguous in Anthropic Admin API responses on API version `2023-06-01`. It is `null` for a key in the Default Workspace, and it is also `null` for an all-workspaces key. Version `2026-10-21` separates the cases with the `scope` field: the Default Workspace key has its workspace's real ID in `scope.workspace_id`, and the all-workspaces key has `scope: {"type": "organization"}`.